**Q: The Kiteworks MCP Server is read-only for files, isn't it? I assumed an assistant could look at documents but not change anything.**

No, it can change files as well as read them. The Claude marketplace listing for the Kiteworks MCP Server (MCP is the Model Context Protocol) names seven file management operations that an AI assistant can perform in Kiteworks: upload, download, read contents, create from content, rename, move, and delete. Downloading and reading contents are the two that retrieve existing material. The other five add, alter, relocate, or remove files in your Kiteworks instance, and deletion is explicitly among them.